Ahmed, a maintenance planner, opens an imported chat and sees his message about an attached pump manual, but the manual is gone. His project's reference documents are missing too.

The import from Claude Enterprise into Claude Desktop on 3P (Claude Desktop on a third-party provider) doesn't bring over project knowledge files or chat attachments. A user's export never includes file contents, so chats keep the messages that mention a file but not the file itself. Ahmed needs to gather the original files and add them back to the project in Claude Desktop.

The only export that includes file contents is the organization export, which only the Primary Owner can run. It leaves out Word, Excel, PowerPoint, and PDF files that Claude created. The organization should keep that export as an archive.